Before recommending a recorded session to her governance committee, Hana wants to write a short note on what it covers, so members can judge whether it is worth their time. The session is Anthropic's webinar "Securing & Governing Claude: The Compliance API and Security Integrations", and its agenda has three topics.

The first is Compliance API essentials: what the API, which gives programmatic access to an organization's Claude usage data, exposes, and how Primary Owners turn it on. The second is fitting Claude into the security stack that a team already runs. The third looks ahead to future evolutions of the Compliance API, describing what Anthropic is building toward to deepen programmatic access to usage data.

In her note, Hana marks the third topic as a preview of work Anthropic is heading toward, not a list of features already released.